**Claude answers, then hangs silently on a tool call. Where's the error?**

*I'm new to self-hosted Claude Managed Agents. Chatting works, but once the agent tries `bash`, nothing happens. I figured a broken setup would at least throw something.*

A missing worker produces no error. The worker is the process that runs tools such as `bash`, and it has to be polling the session's environment. When none is, Claude can still reply, but the session waits at the first call that requires a worker.

Check that a worker is polling the environment this session uses. The stalled session moves on as soon as a worker runs the pending call. Also check the session's memory stores, because a failure to mount them stalls a session too.